**Who approves the senior technical roles in MCP**

In the Model Context Protocol (MCP) project, a candidate backed by a single Maintainer or Core Maintainer and then approved by the Core Maintainers becomes a Maintainer, with merge rights in a named area. A candidate nominated by a majority of the sitting Core Maintainers and approved by the Lead Maintainers becomes a Core Maintainer. There is a second route to that higher role, because Lead Maintainers can skip the nomination and make a direct appointment.